**A colleague told me that Lusha's page in the Claude marketplace mentions SOC 2 Type II. Is that right, and is anything else named?**

Your colleague is right. Lusha's listing in the Claude marketplace says that Lusha is "Backed by GDPR, CCPA, SOC 2 Type II, and ISO 27701 compliance." That makes four items in total: SOC 2 Type II is joined by GDPR, CCPA and ISO 27701. The statement is the listing's own claim about Lusha, the B2B database and sales intelligence platform whose plugin brings verified contact data and company data into a Claude chat.